How often may a monitoring script ask for fresh numbers? A developer of a smart-home voice assistant has a loop that requests Claude usage every five seconds, all day, to feed a status page.

That is faster than the legacy Usage and Cost API supports. For sustained use of `/v1/organizations/usage_report/messages` and `/v1/organizations/cost_report`, the supported rate is one poll per minute. More frequent polling is acceptable for short bursts, such as downloading the pages of a paginated result. A dashboard that needs frequent updates should cache results, so the status page reads a stored copy while a background task refreshes it once per minute. Little is lost by slowing down, since usage data typically appears within about 30 minutes after a request completes.

The API is supported for Claude Console organizations with Admin API credentials. New integrations should use the Usage and Cost Analytics API (beta).